At a federal agency, a developer prefers to work in the terminal, and a policy analyst spends her day in Microsoft's office applications. Their IT manager asks whether either can use Claude that way without a second set of admin settings to maintain.

On September 30, 2026, Anthropic announced that the Claude Code command-line interface and Claude for Microsoft 365 were rolling out in early access through the same environment as Claude for Government, its FedRAMP High authorized platform for federal and state agencies, and with the same administrative controls. These two products were in early access at that date, while Claude for Government itself was generally available. To join the early access for either one, the manager contacts Anthropic's public sector team.